On a developer's workstation, a local Ruby server for a genealogy site has been summarizing old letters with Claude since its owner signed in with `ant auth login`. Now every request fails with an authentication error, and the usual reflex is to stop the server and start it again.

The explanation is an expired access token. The sign-in stores that token, and the Anthropic Ruby SDK doesn't renew it, so requests fail once it expires. Renew it from another terminal:

```bash
ant auth print-credentials --access-token > /dev/null
```

The command renews the token and saves the new one if the old one has expired or expires within 2 minutes. The server can keep running, because the SDK reads the new token on its next request. Should the command warn that renewal failed, run `ant auth login` again.